**Q: We upgraded our MCP tunnel from alpha a while back and it's on 3.0.0 now, but the page still lists a Beta token. The next release is out. What would happen if I rotated that token during the upgrade?**

The tunnel clients that use the token would be disconnected. That is the effect of rotating a Beta token, so on release 3.0.0 or later, leave it unrotated when you upgrade.

Seeing a **Beta token** on the tunnel's page in Claude Enterprise is expected for a tunnel that came from a `3.0.0-alpha` release and now runs 3.0.0 or later. Such a tunnel follows the regular procedure for upgrading to a new release, with the Beta token left as it is.